When an API and an authorization server's token endpoint live on the same host, a Claude Tag admin has two ways to clear the 403 "request blocked: this credential's allowed hosts include its own token endpoint". One is to move either of them to another host. The other is to remove the authorization server from federated agent access and reconnect it, listing **Allowed API paths**. When the hosts differ, narrowing is enough: keep just the APIs Claude calls with the token, like `api.example.com`, and drop any wildcard covering the endpoint's host. That edit is made under **Allowed hosts** in the **Edit connection** dialog.